**Python retried the refusal, TypeScript didn't. Bug?**

*Same fallback list, both streaming. The refusal came before any output and had no credit token. Why did only my Python service fall back?*

That difference is expected with the Claude SDKs' client-side refusal fallback middleware (beta), which retries refused requests on models you list. A credit token is the token that can come with a refusal and that the middleware sends on the retry. When a streamed refusal has no token and arrives before any output, Python, Go, and PHP retry it, while TypeScript, C#, Java, and Ruby return it to you.

Check your `betas` option: it defaults to `fallback-credit-2026-07-01`, and an empty list leaves refusals without a token. In TypeScript, the `onError` option is called when a streamed refusal reaches your code, and `no_credit_token` is one of its `kind` values.